The React Native Meeting Embed guide in the partner-built Zoom plugin for Claude describes a typical flow of four steps for putting Zoom meetings in a React Native mobile app:

1. The backend issues an SDK JWT for the mobile client.
2. The app initializes the SDK with `initSDK`.
3. The app joins the meeting or starts it.
4. The app handles the meeting lifecycle and calls `cleanup` during teardown.

Only the first step belongs to the backend; the remaining three happen in the app.